Leilani runs her company's internal Claude Code plugin marketplace. Some plugins live inside the marketplace repository, others in their authors' own repositories, and nobody agrees on who should mark a release so that version constraints from dependent plugins can resolve.

The plugin's source in `marketplace.json` settles it: release tags belong on the repository that the source points at.

* With a `github`, `url`, or `git-subdir` source, that is the plugin's own repository, and the plugin's author creates the tags.
* With a relative path such as `./plugins/secrets-vault`, that is the marketplace repository, and the marketplace maintainer creates the tags.

So Leilani tags `secrets-vault` herself in the marketplace repository, because its entry uses a relative path, and she asks the authors of the `github`-sourced plugins to tag their own repositories.